**Fallback middleware and Resumable Messages**

The Claude SDK's fallback middleware can't be combined with Resumable Messages, the beta feature (header `resumption-2026-10-08`) that continues a paused turn with a token. The middleware returns an error for a request that enables the feature, and automatic resuming doesn't work with it. Use server-side fallback instead, where it is available. One limit applies when the SDK resumes automatically: of the requests that make up a turn, only the first can fall back on the server.